A prospect can match a business owner's customer profile closely and still amount to a cold call if nothing is going on at that company. Cold calling is what the owner was already doing poorly, according to the guide behind lead-finder, a skill in Anthropic's Small Business plugin. For that reason lead-finder makes an intentional choice in its formula: evidence of current activity (called signal) counts for 40% of a lead's score, exactly as much as profile match (called fit).